### Valid credentials for the Compliance API: what's the full list?

*I'm writing a config validator and want to check key prefixes before any request goes out.*

Two key types can call Anthropic's Compliance API, the endpoints under `/v1/compliance/*`:

- A Compliance Access Key, which starts with `sk-ant-api01-`
- An Admin API key, which starts with `sk-ant-admin01-`

A regular Claude API key (`sk-ant-api03-...`) doesn't belong on the list, since it authenticates calls to Claude models.

Your validator also needs a path with no key at all. On Claude Platform on AWS and on Claude Models on Google Cloud (Anthropic managed), callers authenticate to the Compliance API with the platform's credentials instead of a key, so a prefix check doesn't apply to those deployments.